**When a ban on deleting code adds little**

Line alignment for diff debugging was the only benefit of keeping one piece of provably dead code in the TypeScript migration of toml 0.10.2, and deleting it changed nothing. The code strips a `u` prefix in `encoder.py`. Bound by the no-deletion rule in rulebook section S0, Translation A carried it over with the comment "unreachable, ported 1:1", while the scratch Translation B dropped it. Here the blanket ban was judged to be doing low-value work, and the run1-toml difference report in Anthropic's `code-migration-kit-with-claude-code` repository marked the difference "both defensible".